**Q: Hoping to avoid writing a queue poller from scratch for a Claude Managed Agents self-hosted sandbox. Does anything ready-made exist?**

Yes. The piece you mean is the environment worker: the process on your infrastructure that claims sessions from a `self_hosted` environment's queue and runs tool calls locally. Prebuilt workers ship with the `ant` CLI and with the Python, TypeScript, and Go SDKs. With the CLI on a Linux host, starting one looks like this:

```bash
ant beta:worker poll --workdir /workspace
```

Sandbox providers such as Cloudflare, Daytona, and Modal also publish their own platform guides. The feature is in beta, and on Claude Models on Google Cloud (Anthropic managed) you do write your own worker, which calls the Environments Work endpoints.